**Q: How do I get rid of old Claude Cowork tasks, and are they completely gone the second I delete them?**

You can delete a Cowork task at any time with the "Delete" option, and there are two routes to it. Click "⋮" next to the task, or select tasks in your Tasks list and click the trash icon.

Removal happens in two stages. The task leaves your task history immediately, so you stop seeing it right away. Deletion from Anthropic's backend storage systems takes place within 30 days, in accordance with Anthropic's data retention periods. A task that has vanished from your list may therefore remain in backend storage for up to 30 days.